# The Last Three Phases of `/feature-dev`

Anthropic's Feature Development Plugin (feature-dev, in the claude-plugins-official repository) runs a 7-phase workflow in Claude Code through the `/feature-dev` command. Phases 1 to 4 cover discovery, codebase exploration, clarifying questions and architecture design. Phases 5 to 7 build the feature, review it and record the result.

**Phase 5, Implementation,** has the goal of building the feature, and it waits for the user's explicit approval before starting. Once approval is given, the workflow directs Claude to read all relevant files identified in previous phases and to implement the architecture chosen in Phase 4, following the patterns discovered in Phase 2. Codebase conventions are to be followed strictly, the code is to be clean and well documented, and todos are updated as progress is made.

**Phase 6, Quality Review,** aims to ensure that the code is simple, DRY, elegant and functionally correct. It launches 3 `code-reviewer` agents in parallel, each with a different focus. One takes Simplicity/DRY/Elegance, meaning code quality and maintainability. Another takes Bugs/Correctness, meaning functional correctness and logic errors. The third takes Conventions/Abstractions, meaning project standards and patterns. Their findings are consolidated and the highest-severity issues are identified. The user then picks one of three options: fix now, fix later, or proceed as-is. Issues are addressed according to that decision.

**Phase 7, Summary,** documents what was accomplished. All todos are marked complete, and the summary covers four things: what was built, the key decisions made, the files modified, and suggested next steps.